**Why `/private/etc/hosts` is blocked by a rule that names `/etc`**

On macOS, `/etc` resolves to `/private/etc`, so one file can be named by two paths. In Claude Code v2.1.268 and later, the deny rule `Read(//etc/**)` blocks `/private/etc/hosts` too; earlier versions didn't apply such a rule to a path given by its real location. The coverage holds on macOS and Linux for patterns starting with `//` (filesystem root), `~/` (home directory), or `/` (settings source). It is a property of deny and ask rules written through a symlinked directory.